A cancer genetics analyst has three requests in her queue: find which genes change expression after a treatment, find mutations in tumor samples, and see which regions of chromatin are open. Some of the sequencing data is on her own machine and some is public.

The Nextflow Pipelines skill in Anthropic's Bio-Research plugin runs nf-core bioinformatics pipelines, and it works on either local data or public GEO/SRA sequencing data. One pipeline matches each request:

- `rnaseq` is for gene expression and differential expression.
- `sarek` is for germline and somatic variant calling (WGS/WES).
- `atacseq` is for chromatin accessibility analysis.

She would use `rnaseq` for the treatment comparison, `sarek` for the tumor mutations and `atacseq` for the chromatin question.